The debug panel of a smart-home voice app has a slot for "what the assistant said before acting," and it is always empty. The developer's prompt asks Claude Opus 5 to describe its plan first, while the Claude API request sets `tool_choice` to `{"type": "any"}` so that some device tool is always called.

The empty slot is expected under forced tool use (`tool_choice` type `any` or `tool`). A forced response begins with the `tool_use` block, the part that holds the call. Claude writes no explanation ahead of it, even when asked for one. It skips thinking as well, so no `thinking` block appears. Anthropic's testing suggests that the missing explanation doesn't reduce performance.

The developer can remove the slot, or switch `tool_choice` to `auto`, which lets Claude think or explain before calling a tool but no longer guarantees a call.